**`defer_loading: true` and the prefix check**

`defer_loading: true` keeps a tool out of Claude's context until a message or tool search result refers to it. It also keeps the tool out of the prefix check, which a Claude API request fails on models with preserved thinking when changes to `system`, `tools`, or earlier messages invalidate thinking. Before the first reference, adding, updating, or removing the deferred tool isn't a change. After it, those edits are changes. Turning `defer_loading` on or off counts as changing `tools` as well.